`poller()`, found under `client.beta.environments.work` in the Python SDK, yields `work` items from the queue of a Claude Managed Agents self-hosted environment, one where tool execution happens on your infrastructure. Its keyword arguments are `environment_id`, `environment_key`, `drain`, `block_ms`, `reclaim_older_than_ms` and `auto_stop`. With an `AsyncAnthropic` client it is consumed using `async for`:

```python
async for work in client.beta.environments.work.poller(
    environment_id=environment_id,
    environment_key=environment_key,
    block_ms=None,
    reclaim_older_than_ms=2000,
    drain=True,
    auto_stop=False,
):
    ...  # start a fresh container for this work item
```